"Many low-confidence predictions" is one of the issues in the troubleshooting table of `label_transfer.md`, the scANVI label transfer reference in the scvi-tools skill of Anthropic's bio-research plugin. In label transfer, a model trained on an annotated reference predicts cell types for unannotated query data, and each prediction carries a confidence score. The file attributes a large number of low scores to the query containing novel cell types. Its solution is to annotate the low-confidence cells manually.